**I'm new to connectors. I assumed I'd have to export files from Benchling and upload them to Claude. Is there a direct way, and where do I turn it on?**

Exporting isn't necessary. The Benchling connector lets Claude pull data directly from your Benchling workspace. To set it up, open Customize → Connectors in Claude, connect Benchling from there, and sign in with your Benchling account. It is a remote connector, so this works in Claude on the web. With the sign-in done, Claude can reach your electronic lab notebooks, experimental protocols, and study data, and you can begin asking about your studies in plain language.